To have Claude's iOS or Android app ask before every read of accounts linked through Personal Finance (a US-only beta for Pro, Max, and Ultra), set Plaid, the bank-connection network, to "Needs approval." The exception is a chat set to "Automatically approve." For no access pick "Blocked," and to restore it pick "Always allow." New chats follow the same selection. The path is the "+" beside the message box, "Connectors," "Plaid," and then "All tools" on iOS or "Set all tools" on Android.